**Q: I'm storing Claude responses for replay and noticed each `thinking` block comes with a `signature`. What information does it record?**

On the Claude API, the `signature` records three things: the conversation record, the previous thinking block, and the model that produced this block. These matter when you send the block back in a later request. The API first runs a model check, asking whether the model you are calling now reads blocks from the producing model. After that it runs a prefix check, asking whether the conversation before the block is unchanged. One distinction is easy to miss: the producing model is recorded in the signature, but the `model` field of your request is not part of the conversation record, so calling a different model is not treated as an edit.